StackHawk HawkScan is a plugin listed in the Claude marketplace, at claude.com/marketplace/plugins/stackhawk-hawkscan. According to its listing, the plugin lets users configure, run, and interpret HawkScan DAST results inside Claude Code. DAST stands for dynamic application security testing. The three verbs cover the span of the work: setting up a HawkScan scan, executing it, and making sense of what it reports.